**Should a new integration use the Enterprise `cost_report` endpoint?**

*An older script of ours calls `cost_report` under `/v1/organizations/analytics/`. I planned to copy that pattern for a new Claude Enterprise spend tracker. A colleague says the entire Claude Enterprise Analytics API is legacy now. Who's right?*

Neither of you, quite. Four cost and usage report endpoints under `/v1/organizations/analytics/` are legacy: `usage_report`, `cost_report`, `user_usage_report`, and `user_cost_report`. They remain supported, so your older script still has a supported endpoint. Build the new tracker on the Usage and Cost Analytics API instead, which is the recommended choice for new integrations. A migration guide exists if you decide to move the old script too.

Your colleague overstates it, because the remaining Claude Enterprise Analytics API endpoints are not legacy.